Kenji, a graduate student, is about to share a data-cleaning tool with his lab. The front page of his repository is empty, and he wonders what a first-time visitor should find there.

Anthropic's Engineering plugin has a `documentation` skill that outlines this front page, the README, in four parts. It opens with what the project is and why it exists. Next is a quick start, for which the skill sets a target of less than 5 minutes to first success. Configuration and usage follow, and the last part is a contributing guide. Kenji can write a paragraph on the problem his tool solves, then the commands that get a labmate to one cleaned file in under 5 minutes, then the settings, then how to contribute. The phrase "create a README" triggers the skill.